**Claude ran `cd /tmp` in one turn, and the next command landed somewhere else. I start a fresh shell for each bash tool call. What am I missing?**

The fresh shell is the cause. Session state for Claude's bash tool is client-side, which makes your application responsible for maintaining the shell session between turns. Keep a single bash process alive across tool calls and send every requested command to it. The working directory, environment variables and created files then carry over to the next command.

This Python list shows commands that depend on a shared session:

```python
commands = [
    "cd /tmp",
    "echo 'Hello' > test.txt",
    "cat test.txt",  # The session is still in /tmp
]
```